`findstr`, fed with the PATH variable in Windows CMD, shows whether the Claude Code install folder is among the directories searched for programs:

```batch
echo %PATH% | findstr /i "local\bin"
```

If the command prints nothing, the folder is missing. Open System Settings, go to Environment Variables, and add `%USERPROFILE%\.local\bin` to your User PATH variable. Restart the terminal, then run `claude --version` to verify that Claude Code starts.